Sam, a mobile developer, has been estimating how full his Claude Code session is by counting the files Claude has opened. He also isn't sure that his project instructions were picked up at all. Example token figures he has seen elsewhere are only illustrative, since real counts vary with CLAUDE.md size, MCP servers, and file lengths.

The `/context` command gives him real numbers at any point in the session:

```
/context
```

It displays a live breakdown of actual context usage by category, together with optimization suggestions. The output also shows which CLAUDE.md files and auto memory files loaded, and both kinds enter the context before he types anything. That settles his two questions: what is taking up space, and whether his project's CLAUDE.md is among the loaded files.